**We already have a commitment with Anthropic. Would BlackLine have to be a completely separate purchase?**

Not necessarily. BlackLine Systems, the agentic finance and accounting platform powered by Verity AI and Claude, is available through the Claude Marketplace, and an organization that has an existing Anthropic commitment can apply that commitment to it. The option depends on already holding such a commitment. For working out how to proceed, the BlackLine listing on the Claude Marketplace invites buyers to contact the team to find the right path for their organization.